A build engineer setting up a machine for anthropics/anthropic-sdk-csharp, the official C# SDK for the Claude API, needs to pick a toolchain version. He also wants to know whether code written for older runtimes ever gets tested.

The repository's CLAUDE.md says the libraries multi-target modern .NET plus `netstandard2.0`, meaning they compile for several target frameworks. He should build with a .NET SDK at least as new as the newest target framework.

Tests run on .NET and on `net472`. The `net472` run is what exercises the `netstandard2.0` build, and in CI it runs on Windows. With that pairing, both sides of a `#if` conditional-compilation split get tested somewhere.